Two weeks separate a Release Candidate of the Model Context Protocol (MCP) from the release of the new protocol version. An SDK in the top support tier must have the new protocol features implemented before that release happens, and every conformance test must pass against it. These are the feature-support conditions for Tier 1, the "fully supported" level of SEP-1730 (proposal created 2025-10-29), a finalized historical record that does not track later protocol changes.